**Any special handling of the egress gateway values when Amazon VPC CNI is what enforces network policy? We're deploying self-hosted Claude Managed Agents on such a cluster.**

Yes, two things differ in the `egress.gateway` block of `cma-values.yaml`, which configures how sandboxes use the `cma-egress` proxy.

First, `apiServerCIDRs` needs an extra entry. Besides the API endpoint's addresses, which `kubectl get endpoints kubernetes -n default` prints, add the `CLUSTER-IP` of the `kubernetes` Service as a `/32`. This command shows it:

```bash
kubectl get service kubernetes -n default
```

Second, leave `apiServerPort` at `443`. Other clusters set that value when the API endpoint uses a different port, but that rule doesn't apply when Amazon VPC CNI enforces network policy. With both in place, run the `helm upgrade` for the `cma` release.